**Need Foundry sign-in in Claude Desktop on 3P to pass device and token-protection Conditional Access. Fleet is Windows, macOS, some Linux. Which flow?**

Use `broker` as the value of `inferenceFoundryAuthFlow`, the managed-configuration key that selects how Entra ID sign-in runs. With it, Claude Desktop signs in through the operating system's identity broker: Web Account Manager on Windows and Company Portal on macOS. This flow can satisfy Conditional Access device policies and token-protection policies. Your Linux machines are the exception, because the broker flow does not work on Linux. Those devices are left with the key's other two values, `device-code` and `browser`. Before switching, add the broker's redirect URIs to your Entra ID application registration.